**Why a progress question in a new thread falls flat**

Asking Claude about an ongoing task from a brand-new Slack thread starts a second session, and that session has no knowledge of the one running the task. To reach the session with the full context, go back to the task's own thread and reply there. A short message does the job in Claude Tag:

```text
Status check — what's done and what's left?
```

No new @-mention is needed once Claude is working in that thread.